**`Error: No such tool available: <tool name>` just showed up in Claude Code. Is my session broken?**

No. The message means Claude called a tool by a name that isn't in the session's tool list. You get the same error for a call whose tool name Claude Code cut to 200 characters.

Claude Code hands the error back to Claude as the result of that tool call, and the turn keeps going. Claude reads the error and continues, so when it happens once there is nothing for you to do. Repeated failures on the tools of an MCP server are a different matter, and then the server's status is worth checking with `/mcp` in the session or `claude mcp list` in your shell.